**Q: I want overall feedback in one place and line-level remarks next to the code. How does the basic Claude Code Action review example ask for that?**

The prompt in the basic auto-review example of the Claude Code Action solutions guide ends with three instructions:

```
Use `gh pr comment` for top-level feedback.
Use `mcp__github_inline_comment__create_inline_comment` (with `confirmed: true`) to highlight specific code issues.
Only post GitHub comments - don't submit review text as messages.
```

General feedback on the pull request therefore goes through `gh pr comment`, while specific code issues go through the inline comment tool, called with `confirmed: true`. The third line tells Claude to post only GitHub comments and not to submit the review text as messages. Both tools also appear in the example's `--allowedTools` list, which is passed in `claude_args`.